On a self-hosted Claude Managed Agents server, `web_search` and `web_fetch` start out disabled. No agent can use either one until the operator turns them on. After that, `web_search` searches the web and `web_fetch` reads pages, both through the inference provider. Turning them on has a consequence to weigh first: search queries and fetched URLs can carry text from a session to the provider's search service and to the sites that an agent reads.